Three cloud platforms, Claude Platform on AWS, Claude Models on Google Cloud (Anthropic managed) and Amazon Bedrock (bedrock-runtime), share a core set of models for adaptive thinking, where Claude determines per request whether to think. All three list Claude Fable 5.2, 5.1 and 5; Claude Opus 5.6, 5.5, 5, 4.8, 4.7 and 4.6; Claude Sonnet 5.6, 5.5, 5 and 4.6; and Claude Haiku 5.5. For bedrock-runtime, the Messages API is the only API listed.